**Storage folder** and **Trusted folders** are where Claude Desktop shows Cowork's file locations under the unified Claude experience, in which chat and Claude Cowork share one conversation. **Storage folder**, found in **Settings**, is the folder Cowork saved its work to, and it still exists. **Trusted folders** lists the folders you gave Cowork access to. The model picker and the Code tab haven't moved from their earlier places.